An IT administrator gets a request from the security team to turn on hosted vulnerability scanning for the company's code, and he needs a checklist before he says yes. The feature is Claude Security. According to Anthropic's AI-native SDLC playbook of August 21, 2026, it is available to Claude Enterprise organizations in public beta, so the first check is whether the company has Claude Enterprise.

The playbook lists five further requirements:

- The Anthropic GitHub App is installed on the target repositories, which must be on cloud-hosted github.com.
- Claude Code on the Web is enabled.
- Extra Usage is turned on with a spend limit set.
- The people who run scans have premium seats.
- An admin has switched the feature on at claude.ai/admin-settings/claude-code.

The spend limit matters because scans are billed on consumption, and Claude Code on the Web is where suggested patches are reviewed and applied.